**Why doesn't my error handler catch refusals from Claude Fable 5.2?**

*My script treats any non-200 status as a failure. I assumed a request blocked for safety reasons would come back as a 4xx, but nothing ever trips the check.*

A refusal is not an HTTP error. On Claude Fable 5.2 (`claude-fable-5-2`), safety classifiers may decline a request, and the Messages API reports that as HTTP 200 with `stop_reason` set to `"refusal"` in the JSON body. A status check alone treats it as a success.

Inspect the stop reason instead. In bash, with the JSON response stored in `$response`:

```bash
if [ "$(echo "$response" | jq -r '.stop_reason')" = "refusal" ]; then
  echo "request was declined"
fi
```

To have another model take over after such a decline, opt in with the beta `fallbacks` parameter.